`designs.csv` is the design table produced by a Binder Gauntlet run (binder-gauntlet skill, anthropics/life-sciences repository), with one row per miniprotein binder design. Its columns begin with:

```
id, sequence, length, generator, site
```

A `<predictor>_interface_confidence` column follows for each structure predictor, then `pose_agreement`, `cluster` and `notes`. The `pose_agreement` value is the DockQ score between the design model and each predictor's refold of the complex, or the mean of those scores.